Difficulty in an MCP server evaluation can come from several places. A question can be multi-hop, so that the LLM works through sub-questions and sequential tool calls and each step builds on earlier findings. It may force paging across multiple pages of results, or it may send the LLM into old data, 1-2 years out of date, after niche information. Deep exploration and difficulty are mandatory, while these techniques are options, according to the MCP Server Evaluation Guide in the mcp-builder skill of Anthropic's anthropics/skills repository.